**I restrict web search to a few domains on every Messages API request. What happens to that config in Claude Managed Agents?**

The field names survive, and the location changes. Claude Managed Agents (beta) uses the same four web search and web fetch settings as the Messages API: `allowed_domains`, `blocked_domains`, `max_content_tokens`, and `user_location`. You no longer repeat them per request. Set them once, on the `web_search` and `web_fetch` entries of the agent toolset's `configs` array.

Spelling varies by SDK. Java and PHP use `allowedDomains`, `blockedDomains`, `maxContentTokens` and `userLocation`. C# and Go use `AllowedDomains`, `BlockedDomains`, `MaxContentTokens` and `UserLocation`, and they name the array `Configs`.